**`is_error: true` for refused and unavailable browser calls**

In the Claude API's browser use tool (`browser_toolset_20260801`), `is_error: true` also covers calls that your executor declines or cannot run. The executor is your application's browser automation, and members are the individual tools in the toolset, such as `navigate`. Two common cases are a refused navigation scheme and a disabled or unimplemented member, with example texts in that order:

```text
Error: Navigation refused. Only http and https URLs are allowed.
Error: javascript_exec is not enabled in this environment.
```

Each goes in its own `tool_result` with `"toolset_name": "browser"`.